**`tool_result` in the second request of a text editor exchange**

`tool_result` is the content block that carries file contents back after a `view` call from Claude's text editor tool. The application reads the file, places the block in a `user` message and copies the `tool_use` block's `id` into `tool_use_id`. The request repeats `tools`, the original prompt and Claude's assistant turn. In the Anthropic Python SDK, with the file shortened:

```python
response = client.messages.create(
    model="claude-opus-5-6",
    max_tokens=1024,
    tools=[{"type": "text_editor_20250728", "name": "str_replace_based_edit_tool"}],
    messages=[
        {"role": "user", "content": "There's a syntax error in my primes.py file. Can you help me fix it?"},
        {"role": "assistant", "content": [
            {"type": "tool_use", "id": "toolu_01AbCdEfGhIjKlMnOpQrStU",
             "name": "str_replace_based_edit_tool",
             "input": {"command": "view", "path": "primes.py"}},
        ]},
        {"role": "user", "content": [
            {"type": "tool_result", "tool_use_id": "toolu_01AbCdEfGhIjKlMnOpQrStU",
             "content": "1: def is_prime(n):\n..."},
        ]},
    ],
)
```